**The constructor of `JWTTokenVerifier`**

`JWTTokenVerifier`, an example token verifier for the Model Context Protocol (MCP) Python SDK, does its setup in `__init__`. It downloads the authorization server's metadata with HTTPX2, raises a `RuntimeError` when the `issuer` field differs from `ISSUER`, and creates a PyJWT key client from the `jwks_uri` field. The fetch happens at startup, so the server exits if the authorization server can't be reached.

```python
ISSUER = "https://auth.example.com"
METADATA_URL = "https://auth.example.com/.well-known/oauth-authorization-server"


class JWTTokenVerifier(TokenVerifier):
    def __init__(self) -> None:
        metadata = httpx2.get(METADATA_URL).raise_for_status().json()
        if metadata["issuer"] != ISSUER:
            raise RuntimeError(f"Unexpected issuer: {metadata['issuer']}")
        self.jwks_client = jwt.PyJWKClient(metadata["jwks_uri"], timeout=5)
```